The Validity Engage plugin for Claude provides five tools, the named functions that the plugin makes available in Claude:

- `ask_ValidityEngage`
- `engage_suggestions`
- `get_user_profile`
- `get_weekly_trends`
- `show_email_preview`

The plugin as a whole is read-only and retrieves Inbox placement, Deliverability, and Competitor Intelligence & Inspiration data from Validity Engage. Among the tool names, `ask_ValidityEngage` is the only one written with capital letters.